**I'm building a table of artifacts with a name and a date column. I've been treating `created_at` as the day the artifact first appeared and `title` as always filled in. Is that right?**

Both assumptions need adjusting. In the response of the Claude API compliance endpoint `GET /v1/compliance/apps/artifacts/{artifact_version_id}`, `created_at` is the creation timestamp of the artifact version you requested, so label the column as the version's date. It is a string in date-time format, such as `2019-12-27T18:11:19.117Z`. The `title` field holds the artifact title, but its type is string or null, so your name column has to handle rows where no title is present.